Dental practices dictate visit notes into a transcription product that cleans them up with Claude, so the vendor's organization processes protected health information (PHI). The vendor has a Business Associate Agreement (BAA) with Anthropic and hopes one practice group can keep safety data in its own storage.

The feature for that is Enterprise Frontier Safeguards (EFS), in beta for companies that offer it to customers, but this organization can't get it by accepting the terms. On Claude Platform, acceptance grants EFS access only to organizations that don't process PHI, and holding a BAA creates no exception.

Changing clouds doesn't solve it. For a company with a BAA, EFS is not currently available on Amazon Bedrock or on Claude Models on Google Cloud (Google managed).